"I only typed two sentences," says Aiko, a research coordinator, after one delegated multi-step task used far more than her week of casual questions. Her admin wants to explain why.

On Claude Enterprise, surfaces differ in token intensity. Core chat is lower intensity: usage scales with message length and conversation history. Claude Code is higher, because each coding session includes system prompts, file context, tool calls, and multi-turn reasoning. Claude Cowork, which Aiko used, is also higher. Its agentic workflows, multi-step task execution, and Skills generate significant intermediate token usage that may not be visible to the end user.

The admin's fix is to set expectations. People running these workflows may not realize that a single Cowork task or Claude Code debug session can consume many more tokens than chat, so that context belongs in any user onboarding the admin sends.